`BetaMessageBatchNewParams` carries `Betas`, a `[]anthropic.AnthropicBeta` slice, in the Claude Go SDK. The struct describes a whole Message Batch (Messages API requests run asynchronously), so the beta names are given at the batch level, at creation, through `client.Beta.Messages.Batches`. The example enables `output-300k-2026-03-24`, which raises the `max_tokens` cap to 300,000 on supported models but not on Claude Opus 5.6 or Claude Sonnet 5.6.

```go
params := anthropic.BetaMessageBatchNewParams{
    Betas:    []anthropic.AnthropicBeta{"output-300k-2026-03-24"},
    Requests: requests, // []anthropic.BetaMessageBatchNewParamsRequest
}
batch, err := client.Beta.Messages.Batches.New(ctx, params)
```